Detaching most Claude Tag Bundles from a channel by hand is refused while Claude Tag read-only mode is on. One of the exempt Bundles can be attached, detached, or deleted by people wherever it is attached, yet nobody can convert it into a normal Bundle or give a normal Bundle its status while the mode stays on. That is the on-call Bundle. The Claude Tag API connected with these rules is a beta restricted to Claude Enterprise organizations.